For Amazon Bedrock (bedrock-runtime), the Messages API is the one API with classifier refusals, which are responses where a safety check declined the request and `stop_reason` is `refusal`. The feature is available, not beta. The covered models, by family, are Claude Fable 5.2, 5.1 and 5; Claude Mythos 5.2 and 5.1; Claude Opus 5.6, 5.5 and 5; Claude Sonnet 5.6 and 5.5; and Claude Haiku 5.5. Claude Mythos 5 is not among these eleven.